For convenience, Oleg gave his self-hosted Claude Code runners a broad compute role in the cloud project where they live next to the self-hosted Agent Proxy (public beta). A colleague asks whether a session could use that role to touch the proxy's machine.

It could, and setup rules this out. In any cloud project or account hosting the proxy, a runner, or the orchestrator that starts on-demand runners, the identities sessions can use must not be able to:

- create, change, or delete VMs, with the single exception of a runner deleting its own VM
- run commands on VMs
- deploy code
- read or copy disks, snapshots, or VM images

Oleg checks more than the runners' role. The proxy's cloud identity and the credentials in Claude Tag bundles or the secrets file are also usable by sessions, so they face the same limits.